**Q: Besides cases, what else can I read under compliance review in the Anthropic TypeScript SDK? I've heard of notices and items.**

Both are available in beta under `client.beta.compliance.review`, and they are read in different ways. Notices are listed, and an item is fetched by its ID.

```ts
const notices = await client.beta.compliance.review.notices.list({ ...params });
const item = await client.beta.compliance.review.items.retrieve(itemID, { ...params });
```

For notices, `list` sends GET /v1/compliance/review/notices and returns a `BetaComplianceReviewNoticesPageCursor`. For items, `retrieve` sends GET /v1/compliance/review/items/{item_id} and returns a `BetaComplianceReviewItem`. The item call needs the item's ID as its first argument, whereas the notices call has no ID argument.